Two editors at a trade magazine disagree about their AI assistant. One says it is practically a member of staff. The other says it is a private helper that each writer happens to use.

Claude Academy's "Tool or teammate?" exercise, from the course Building Effective Human-Agent Teams, gives them a way to settle it. The exercise judges whether an AI tool is a personal tool or closer to a teammate with three questions, asked one at a time with a wait for each answer:

1. Does it act under its own name and sign-in, or under the user's?
2. Does it remember the team's goals between conversations, or start fresh each time?
3. Can it read what the team writes in shared spaces, or only what a user pastes in?

The questions line up with a multiplayer agent's three capabilities: identity and credentials, shared memory, and shared context.